New hires at a telecom provider get a page showing what is inside each Claude plugin, and the developer maintains those contents lists manually. The Claude Enterprise Plugins API supplies them in the plugin object's `components` field, which covers the served version (the one members are given). Each entry has `type`, `name`, and `description`. The `type` is one of `skill`, `mcp_server`, `command`, `agent`, `hook`, or `cli`, and entries arrive sorted in that type order, then by name. What `name` means varies: an MCP server uses its key in the manifest, a hook uses the event it runs on, and a CLI uses the executable's name. For those three types `description` is always `null`, so the page should omit that line for them. The entire `components` field is `null` when not recorded.